Every time the author of a football statistics bot reworded the description of his "look up player" function, he edited a script, ran it from the terminal, and scrolled through raw output to see whether Claude chose to call it. He already drafted ordinary prompts in the browser and wanted the same quick loop for this work.

The Console Workbench, at https://console.anthropic.com/workbench, gained that on November 20, 2024, when Anthropic added support for tool use there. Tool use is the Claude API capability in which Claude calls tools, such as a player lookup, as part of answering. With Workbench support, he could try a prompt together with his tool in the Console, adjust the wording, and change the bot's code only after the behavior looked right.